Emergent keeps a GitHub repo of Claude Code skills (reusable instruction files) as a shared knowledge base, said co-founder and CEO Mukund Jha in "The Claude Code guide for startups" (August 20, 2026). The repo quickly bootstraps a Claude Code session with known Emergent details such as database and data warehouse location, some schema information and overall company context. On upkeep, Jha said "it is ok to live with slightly outdated context files as long as the agent can quickly verify and course correct."